**Restoring a permission revoked by mistake**

While tidying up, a Microsoft Entra administrator named Sofia revoked four permissions from Claude's Microsoft 365 connector. Three were intentional: `ChatMessage.Send`, `ChannelMessage.Send`, and `Chat.Create`, which Claude needs to start chats and send messages in Teams. The fourth was a slip, and the sales team relies on it.

There are two ways to undo a revoke. A Global Administrator can open an admin consent link for the connector, or select **Grant admin consent** on the **Permissions** page of **M365 MCP Server for Claude** in the Microsoft Entra admin center.

Either route approves every permission the connector requests, not only the one Sofia wants back. The three Teams permissions return as well. Afterward, she has to revoke them again: on the **Admin consent** tab, she finds each under **Microsoft Graph**, selects **Revoke permission** from its menu, and confirms.